The token response in Enterprise Managed Auth, the Claude Team and Enterprise feature that connects users to an MCP connector without OAuth consent, is a standard OAuth token response. Your authorization server returns it after validating the identity assertion, the signed JWT from Claude, and finding the user. Include `expires_in`, and don't issue a refresh token for this JWT bearer grant. Keep issuing refresh tokens in the interactive OAuth flow, which relies on them.